Webex Suite MCP, the integration behind the Webex for Claude marketplace listing, brings Webex messaging into Claude. With it a user can search across all of their Webex spaces and messages, read or send messages, create and manage spaces, and share or download files. The listing notes that this happens without opening Webex. It gives the example prompt "What's the latest update in the launch-readiness space?"